**How do I hook a private MCP server to a managed agent in the Console once my tunnel is running?**

For Claude Managed Agents with MCP tunnels (research preview), which reach private Model Context Protocol (MCP) servers, follow these steps in the Claude Console:

1. Create a session on the Sessions page (`platform.claude.com/sessions`) and select **Create new agent**, which lets you edit the MCP server list.
2. Click **MCP server** under **MCP servers** and open the dropdown. Tunnels in the session's workspace with at least one active certificate are listed first, above the public connector catalog.
3. Pick the tunnel. Enter the **Subdomain** your proxy routes to a specific MCP server and the **Path** that server expects.

The **Resolves to** line displays the exact URL.